**`system/permission_denied` stream events in bare headless sessions**

`system/permission_denied` is a stream event that bare headless sessions emit when a tool call is auto-denied. Version 0.3.223 of the Claude Agent SDK for TypeScript introduced this for such sessions. "Bare headless" covers two cases: running with the `-p` flag, and calling the SDK's `query()` without `canUseTool`. A consumer reading the stream in either case can see the denial as its own event.